**Two reasons the API rejects a Claude Code auto mode request**

An auto mode request from Claude Code can be refused with HTTP status 400 when it comes from a Claude Code version older than the minimum the API accepts. The same refusal happens when the request arrives without the server-side check that belongs to auto mode. Both situations produce one message, which begins `API Error: 400 Auto mode needs a newer version of Claude Code`. Anyone diagnosing it should consider both the installed version and whether that check is present in the request.